**Q: When we moved to Claude Opus 5 we just copied over the effort values we'd picked for the previous model. Those were carefully tested, so they should still be right, shouldn't they?**

They were tested on a different model, so check them again. If effort defaults were carried over from a prior model to Claude Opus 5, re-run an effort sweep on your own evals. A sweep means running the same evals at different effort levels and comparing results.

One reason to retest is that efficiency at lower effort improved compared with Claude Opus 4.8. On Claude Opus 5, `low` and `medium` give strong quality with far fewer tokens and less latency than higher settings. The default, `high`, is the recommended starting point.